When Playwright cannot connect to the Canopy app at http://localhost:6174, the thing to check is whether the dev server is actually up, because screenshots are impossible without it. The intended order is to launch the server as a background process with `pnpm dev &`, watch for the output "VITE ready" or "Local: http://localhost:6174", and take screenshots only once one of those has shown. The Canopy build plan in Anthropic's archived riv2025-long-horizon-coding-agent-demo repository gives its agent this sequence and labels it critical.